The invention screen memo is the deliverable of the `/ip-legal:invention-intake` skill in the ip-legal plugin of Anthropic's claude-for-legal repository. It opens with a bottom line of PURSUE, INVESTIGATE or DECLINE and one sentence giving the reason in plain language. A table follows with six rows: novelty signals, obviousness flags, § 101 eligibility (US patent subject-matter eligibility), public disclosure / bar dates, detectability and strategic value. Each row holds a ✓ / 🟡 / 🔴 verdict and one-line reasoning. The memo closes with open questions that would change the answer and a next-steps decision tree.